A site reliability engineer rebuilds her team's container image whenever she finds time, while laptops get desktop app updates on IT's schedule. The image carries the Claude Code copy that the company's startup program runs on an SSH host.

With Claude Desktop on 3P, the order matters. Where a corporate launcher (the organization's program that starts Claude Code) runs its own copy, she should update that copy before devices update. Any Claude Desktop update can raise the Claude Code version that it passes to the launcher, and the versions Claude Desktop accepts are counted from that one.

To find the target, she opens the Claude Desktop release notes, which list the `Bundled Claude Code version` under each release. She should avoid pre-release builds and releases that need a newer Claude Desktop, since Claude Desktop accepts neither.